**Incident timeline: Bundle changes attempted during an outage**

An engineering team on Claude Enterprise runs Claude Tag with read-only mode on, so claude.ai and Slack refuse certain manual changes (the Claude Tag API is in beta). During an outage, responders try to widen what Claude can use in `#payments-incident`. Access comes from Bundles, which hold items such as instructions, repositories, plugins, credentials, and domains.

**02:10.** A responder attaches the on-call Bundle to the channel. *Allowed.* The on-call Bundle and a channel's own Bundle can be attached, detached, and deleted wherever they're attached.

**02:18.** She tries to attach the ordinary "Payments" Bundle to the same channel. *Refused.* Any other Bundle can't be attached to or detached from a channel, group direct message, or workspace by hand.

**02:21.** A colleague tries to turn "Payments" into the on-call Bundle. *Refused*, as turning an on-call Bundle back into a normal one would be.

**02:30.** A person who can edit the channel adds a repository to the channel's own Bundle. *Allowed.* Channel editors may change that Bundle's contents.

**02:41.** A Claude Tag admin adds a domain to "Payments" in claude.ai. *Allowed.* Organization owners and Claude Tag admins can create Bundles and change what they hold, and some other people can make limited changes.

**02:55.** A channel rule is set that applies "Payments" to many channels at once, including this one. *Not blocked*, since the mode doesn't cover channel rules. Claude now has that Bundle's access here.

**Next morning.** An attempt to delete a stale ordinary Bundle still attached to a workspace is *refused*. Detaching a different one from the Slack defaults (Claude Tag's **Slack** page in claude.ai) is *allowed*.